Fine-tuning is further training applied to a language model that has already been pretrained, using additional data. The model begins to represent and mimic the patterns and characteristics of that dataset, which makes the process useful for adapting it to a specific domain, task, or writing style. There is a pitfall. The fine-tuning data can affect the model's performance and its biases, so the data and its potential impact both require careful consideration. The Claude API does not currently offer fine-tuning.